**Q: How do I listen for an event in Zoom Rivet?**

Call `event` on the client's `webEventConsumer`. In Rivet, Zoom's JavaScript package `@zoom/rivet`, event subscription follows this pattern:

```js
client.webEventConsumer.event(eventName, handler)
```

The call takes two arguments in that order: `eventName` is the name of the event you want to subscribe to, and `handler` is what handles it. This shape is recorded as one of the key API shapes in the Rivet Reference Map, a reference file of the rivet-sdk skill in the partner-built Zoom plugin for Claude, in the GitHub repository anthropics/knowledge-work-plugins. The same map also notes that the package has event shortcuts, such as `onSlashCommand`.